**Q: I assumed the minimum level in Anthropic's agent security framework would accept basic controls that just add some friction for attackers. Is that how it works?**

No. Anthropic's guide "Zero Trust for AI Agents" says the floor of its Foundation tier, the minimum viable security level for smaller deployments or initial implementations, has been raised. Friction-only controls no longer qualify as Foundation-level security. The reason the guide gives is that AI-accelerated offense has compressed exploitation timelines. The higher floor shows up in specific requirements: Foundation now requires agent identifiers to be cryptographically rooted so that forging an identity is actually hard, and static API keys and shared service-account passwords are no longer a legitimate entry point even at that tier.